Legora CEO Max Junestrand said, "Claude gives us the flexibility to build more diverse solutions faster." Anthropic's customer story about the legal technology company presents this as a benefit that reaches beyond individual productivity gains. It also explains why the point matters in legal tech: every practice area and every jurisdiction has different requirements.